**Image tags and registry pruning for a Kubernetes upgrade**

*Question:* Upgrading self-hosted Claude Managed Agents on Kubernetes. How should the new images be tagged, and is it safe to prune the old sandbox image once they're pushed?

**Answer:** Extract the new release's archive, then build the images from it and push them to your registry. Tag them with the release number of that archive, which is 0.20.0 for an upgrade to 0.20.0.

Don't prune the old sandbox image. Some existing sessions keep using it, so it has to stay in the registry alongside the new images. If you have automated registry cleanup, make sure that it leaves this image in place.